A `404` from List Project Tag Values, the beta Claude Admin API endpoint that lists a project tag key's values, can have two causes tied to the beta. The organization may not have access to project tags (their Admin API is for eligible Claude Enterprise organizations), or the request may be missing its beta header. Calls made through the SDKs or the `ant` CLI carry that header already. A hand-written request must set it each time:

```bash
-H 'anthropic-beta: ce-project-tags-2026-10-09'
```